**Getting a ranked security report on completed agent runs**

To find security issues in agent sessions that have already ended, a team can combine a code pass with a review by Claude. Managed Agents sessions, Messages API logs or Agent SDK logs first become transcripts. Code flags the suspicious items, and Claude examines every session as part of a Claude Managed Agents dynamic workflow. What comes back is a report in ranked order that quotes its evidence. Brad Abrams's October 2026 Claude Cookbook recipe for this is titled "Review your agents' sessions for security issues with Claude."